**Can I run my own script to decide whether Claude Code gets to use a tool? The static allow/deny lists aren't flexible enough for me.**

Yes, that is what Claude Code hooks are for. A hook is a custom shell command that you register, and it can evaluate permissions at runtime. The type you want is a PreToolUse hook, which runs ahead of the permission prompt. Through its output, the hook can do one of three things: deny the tool call, force a prompt, or skip the prompt and let the call go ahead.

Two limits apply. Calls to `EndConversation` skip PreToolUse hooks, so your script never sees them. Also, your hook's approval doesn't override permission rules: a matching deny rule still blocks the call, and a matching ask rule still prompts.